**A savings forecast carried over from the previous model**

A secrets-leak detector, built by a verified team, resends the same rulebook on every call and relies on prompt caching, which bills content read from the cache below the base input price. Forecasting a move from Claude Mythos 5 to Claude Mythos 5.2, the developer keeps "one tenth" in his formula.

One tenth is right for Claude Mythos 5: reads cost 10% of its $10 base input price, or $1 per million tokens. The share changes by model:

- 2.5%: Claude Mythos 5.2, Claude Mythos 5.1, Claude Fable 5.2, Claude Fable 5.1
- 5%: Claude Opus 5.6, Claude Opus 5.5, Claude Sonnet 5.6, Claude Sonnet 5.5

The Claude Mythos 5.2 forecast should apply 2.5% to that model's own base input price, and the formula should look up the percentage per model.